An online course platform grades thousands of short answers with Claude, sending the same long rubric with each one. The developer caches the rubric so it can be reused across requests, yet in the bulk run fewer requests than expected hit the cache.

The run uses the Message Batches API, Claude Platform's feature for processing many Messages API requests asynchronously, along with prompt caching, which reuses shared prompt content between requests. Timing is a likely factor: batches can take longer than 5 minutes to process.

For batches whose requests share context, the 1-hour cache duration is worth considering because it can give better cache hit rates. Most batches complete within 1 hour. The developer can switch the cached rubric to the 1-hour duration and compare hit rates on the next grading batch.